**Decoder rows, skeptic round 1, toml run of code-migration-kit-with-claude-code: what was wrong?**

Three decoder rows had line citations that were off by one. The audit notes from the kit's migration of toml 0.10.2 from Python to TypeScript correct one citation from line 35 to line 36, and two citations from line 148 to line 149. The same audit also caught a labeling mistake: one recursive `load` call had been described as a forward to `loads`. None of this refuted the rows. Skeptic round 1, the inventory audit recorded in `examples/run1-toml/audit-notes.md`, confirmed all 20 rows and treated these fixes as corrections to the quality of the evidence.